A notice in claude.ai may report that a skill is on even though you never activated it. To keep Claude from using it, flip off the switch at the top of the skill's page, or use the skill's menu if that page lacks a switch. This situation arises on an Enterprise plan, where a skill (a directory of instructions, scripts, and resources) that another person shares with you can be delivered in the turned-on state. Anthropic does not review skills shared this way.